**Q: The pages from Anthropic's small-business plugin look pretty plain. Can I give my skill its own colors and a banner up top to liven things up?**

Neither is allowed. The plugin's `artifact-style.md` forbids inventing a new palette per skill. Every artifact (an HTML page produced by a skill) uses the shared color tokens, and the file's reasoning is that "A one-off look defeats the entire point of a house style."

The banner falls under a second rule, which bars adding a hero, an illustration or marketing copy. These pages are "operating tools, not pitches": back-office material for a small business owner, such as a call sheet, a cash snapshot or a reorder list. They open with the standard header instead, which gives the business name, the page's job in one line, and when it was generated.